**Comparison: Three Cross-Component Patterns for Claude Code Plugins**

A Claude Code plugin can bundle several kinds of component, including commands, agents, skills and hooks. The plugin-structure skill from the plugin-dev plugin in anthropics/claude-plugins-official describes three patterns that arrange these components in relation to each other.

**Shared resources** addresses duplicated code. Common helpers such as `test-utils.sh` and `deploy-utils.sh` sit in a `lib/` directory at the plugin root, and commands, agents and hook scripts draw on them. A bash script pulls one in with `source "${CLAUDE_PLUGIN_ROOT}/lib/test-utils.sh"`. According to the skill, the gains are code reuse, consistent behavior and easier maintenance.

**Layered architecture** assigns each directory a role. Commands form the user interface layer, agents form the orchestration layer and skills form the knowledge layer. It also uses `lib/`, but subdivides it: `core/` for core business logic, `integrations/` for external services and `utils/` for helper functions. The skill recommends it for large plugins of 100+ files, for multiple developers and for a clear separation of concerns.

**Plugin Within Plugin** divides a plugin by feature. One `.claude-plugin/plugin.json` covers a `core/` directory of core functionality and an `extensions/` directory of optional extensions, and the core and each extension have their own `commands/` and `agents/` folders. The skill recommends it for modular functionality, optional features and plugin families.

The name `core/` appears in two of these patterns with different meanings. In layered architecture, `lib/core/` contains business logic. In Plugin Within Plugin, `core/` is a top-level directory containing commands and agents.